A meeting-minutes product has a finance question after upgrading: customers liked the summaries Claude Fable 5 produced, so can the same quality now cost less?

Effort, the setting that trades intelligence against latency and cost, gives a way to find out. At `medium` effort, Claude Fable 5.1 roughly matches Claude Fable 5's results at lower cost. The developer should run the product's evals at `medium` and at `low`, and step down from the default `high` only where the scores show that quality holds.

The reverse choice is also open. Claude Fable 5.1's capability gains over Claude Fable 5 appear across all effort levels and are largest at the higher settings. A demanding feature, such as analyzing a year of board meetings, is a reason to test those higher levels too.